A frontend developer at a logistics company had Claude Code set to start with Chrome turned on by default. One Monday her terminal sessions opened without browser access and printed no warning. Over the weekend, IT had deployed `managed-mcp.json`, the file that gives an organization exclusive control over which MCP servers Claude Code loads.

This is the default behavior. Once `managed-mcp.json` is deployed, Claude Code blocks its built-in Claude in Chrome server in terminal sessions. Users no longer get the prompt to install the extension, and sessions with Chrome on by default start without it, silently. When she ran `claude --chrome`, Claude Code exited at startup with an error naming `allowClaudeInChromeWithManagedMcp`; that error appears for users who could otherwise run Claude in Chrome. She passed the setting's name to her administrator, who can set it to `true` in the device's own managed settings (Claude Code v2.1.282 or later).